**Q: For PDFs made with the applying-brand-guidelines skill from claude-cookbooks, the page number goes in the footer, correct?**

Not in this example skill. It places the page number in the header, on the right, with the company logo on the left and the document title in the center. The footer holds three other items: the copyright notice on the left, the date in the center and the classification on the right. The rest of the PDF page layout calls for 1-inch margins on all sides, line spacing of 1.15 and 12pt of spacing after each paragraph. These settings are written for Acme Corporation, the made-up sample brand that the skill uses in the anthropics/claude-cookbooks repository.